**Q: I'm new to the openshell-policy example in anthropics/claude-quickstarts. What does stopping an agent mean there, and how much can I stop at once?**

In openshell-policy (`managed-agents/self-hosted-sandboxes/openshell-policy`), which runs the tools of Claude Managed Agents sessions in NVIDIA OpenShell sandboxes, a stop is an entry in the ledger, the project's record of decisions. Each stop has a scope: one session, every session of an agent, of an environment or of a profile (a kind of agent), or all sessions. `agentpolicy stop` records the entry before anything else. From that moment the dispatcher refuses the covered sessions, because it runs `agentpolicy stopped` before any sandbox is created, reused or restarted. `grow`, which decides agents' proposals for more network access, also decides nothing for them.